Beatriz is puzzled by a failed task in her recipe-tool tests. She expected `12`, the agent answered `12.0`, and the result shows a score of 0.

That is how the Claude Cookbook "Tool evaluation" notebook (published September 10, 2025; Python, model `claude-sonnet-4-6`) grades. Each task is scored by exact string match between the text extracted from the agent's `<response>` tags and the expected answer in the evaluation file:

```python
"score": int(response == task["response"]),
```

A task earns 1 only when the two strings are equal, and 0 otherwise. Surrounding whitespace is stripped from both sides beforehand, but a different number format, different capitalization or an extra word fails the comparison. A missing `<response>` block extracts as `None` and scores 0 as well. Beatriz rewrites her prompt to state the format she wants and records the expected answer in exactly that form.